A separate Google Cloud project is the way to put resources out of reach of particular people or services on Claude Models on Google Cloud (Anthropic managed). Every project has its own Anthropic organization, so the account setup has to be repeated in each one, beginning at step 2, which is enabling the services. A second workspace in the same project wouldn't do the job, because IAM (identity and access management) roles cover all workspaces in a project.